**What's the 325-second number I keep seeing for self-hosted workers, and does it apply to me?**

It is the worker's tool call limit in the Python and Go SDKs for Claude Managed Agents, a beta feature. It matters when your self-hosted worker wraps an MCP server and the MCP client was given no timeout. If a call to that server hangs, the limit acts as the backstop: after 325 seconds, the call becomes an error tool result.

So it applies if your worker is written in Python or Go and your client has no timeout. A TypeScript worker has a different backstop, the MCP SDK's default request timeout, which fires after about a minute. Giving the MCP client its own timeout lets a hung call fail without waiting for the backstop.